**Q: I blocked the metadata endpoint in my Claude Code session containers and now my wrapper script can't fetch credentials. What do I use instead?**

That's expected: the wrapper script and lifecycle hooks share the session container, so the cloud metadata block covers them too. One replacement is to authenticate the token exchange with the session JWT against your own token service, over egress you've allowlisted. The other is a file-based web identity, such as IAM Roles for Service Accounts (IRSA) on Amazon EKS. One condition applies to the first route: behind a self-hosted Agent Proxy, a session JWT exchange needs a runner that registers directly. This is for Claude Code self-hosted environments, in public beta on Team and Enterprise plans.